While designing a database table for an access viewer at a bicycle manufacturer, a developer gives each permission of a Claude role a single text column. The first import shows a row reading only "use", with no hint of what may be used.

A custom-role permission in the Claude Enterprise Admin API has two halves. Each `rbac_role_permission` pairs a `resource`, the thing it applies to, with an `action`, what it grants on that thing. The resource can be the organization's product features, a connector tool, a connector OAuth scope, one connector, or every connector. A row from `GET /v1/organizations/rbac_roles/{rbac_role_id}/permissions` (scope `read:members`) looks like this:

```json
{
  "type": "rbac_role_permission",
  "resource": {
    "type": "connector_tool",
    "connector_id": "mcpsrv_01WxYzAbCdEfGhIjKlMnOp",
    "tool_name": "search_tickets"
  },
  "action": "use"
}
```

The table needs both parts: here, `use` applies to the `search_tickets` tool of that connector.